A platform engineer already runs a coding agent inside a virtual machine. The machine provides the isolation, so she doesn't want a second tool wrapping the agent's process. She only needs something outside the machine that the agent's web traffic passes through.

`srt-proxy` fits this arrangement. It is part of Anthropic's Sandbox Runtime (srt), a research preview in the GitHub repository anthropics/sandbox-runtime, and it can also be invoked as `srt proxy`. It runs SRT's HTTP proxy on its own, with no sandboxed child process. The program that embeds the proxy, called the embedding host, runs the workload elsewhere: in a VM, a container or another sandbox. The host then points the workload's traffic at the proxy. In her case, her host program starts the virtual machine, starts `srt-proxy`, and directs the agent's traffic to it.